**`O_NOFOLLOW`: the flag behind the POSIX requirement**

`O_NOFOLLOW` must be available when a Claude Managed Agents self-hosted worker opens memory files, meaning the local copies of a memory store's contents in the sandbox. That dependency determines which hosts can be used for memory stores in this beta feature: the filesystem has to be POSIX, and Windows hosts are not supported. macOS can serve as a host, though it needs its own procedure for providing `/mnt/memory`.